Memberships at a regional gym chain are being cancelled faster than before, and its owner has a folder of customer comments but no idea how best to analyze them. Anthropic calls the answer delegating the approach: in Claude Cowork, she gives Claude Fable 5 the material and describes the outcome she wants. Anthropic's example prompt fits her case: "Here is last quarter's customer feedback. Find out why cancellations rose and what we should change."

There may be several reasonable ways through such a folder, and the right one depends on what the feedback contains. Anthropic said in July 2026 that Claude Fable 5 makes this choice well. It reads everything, picks an approach, and checks its conclusion against the feedback before presenting it. The owner judges the answer without having to specify how Claude gets there.